**Q: How much detail on adverse event reporting goes in the protocol, and where does the rest go?**

The FDA clinical protocol template in Anthropic's clinical-trial-protocol skill tells writers to describe the reporting procedures for adverse events (AEs) and serious adverse events (SAEs) in the protocol, including timeframes. Further details should go in a MOP or SOP, the study's procedure documents. These should contain a description and a flow chart of when events are reported to regulatory groups and to oversight groups, such as a Data and Safety Monitoring Board (DSMB), a safety monitoring committee or an independent safety monitor. They should also state which study staff complete and sign off on the reports and who will receive notification of the events.